**Seeing the damage before a dangerous command runs**

After once wiping the wrong build folder by hand, release engineer Ingrid reads every destructive shell command twice. When Claude Code proposes one, she opens another terminal to list what would be affected before she lets it continue.

Anthropic's sample mod `blast-radius` addresses that moment. A mod is a Claude Code plugin whose event handlers run inside Claude Code and can step into a tool call. This one holds a risky shell command, such as `rm -rf` or a force push, and shows what the command would change, with buttons to proceed or cancel.

Ingrid can find it in the `claude-code/mods` directory of the `anthropics/claude-code-playground` repository on GitHub. To try it, she clones the repository and loads the mod's directory for one session with `--plugin-dir`. It is shared as is, without support, and runs with her permissions.